**I'm setting up an outbound proxy rule and a request template for Claude Platform on AWS. What should a well-formed call look like at the HTTP level?**

Three pieces identify it. The host follows the pattern `aws-external-anthropic.{region}.api.aws`, with your AWS region filled in. Paths are the Claude API's own, in the form `/v1/{endpoint}`. When you authenticate with SigV4, AWS's request-signing scheme, the service name to sign with is `aws-external-anthropic`.

Your template also needs a header that people coming from Amazon Bedrock won't recognize: `anthropic-workspace-id`. Claude Platform on AWS requires it on inference requests and on resource requests. Neither Bedrock integration, `bedrock-mantle` or `bedrock-runtime`, has an equivalent, so a template copied from Bedrock will be missing it and you must add it yourself.